# Decision guide: `tool_decision` or `safety_event` for blocked actions in Claude Code

Two of Claude Code's OpenTelemetry events describe refused activity. Check versions first, because `safety_event` applies only to a session on v2.1.307 through v2.1.311 that still sends it.

| Your question | Event and filter | Attributes to read |
| - | - | - |
| Was the call allowed or denied, and who or what decided? | `tool_decision` | `decision`, `source`, `classifier_verdict`, `permission_mode`, `tool_name` |
| Did a hook refuse a tool call? | `tool_decision` with `decision` `"reject"` and `source` `"hook"` | `decision`, `source`, `tool_use_id` |
| Which check refused the call or required a permission prompt? | `safety_event`, where `category` names the check | `category`, `decision`, `reason_code`, `rule_source`, `tool_name`, `tool_use_id` |
| Which result or turn end did a hook block? | `safety_event` with `category` `"hook_review"` | `category`, `hook_event`; `tool_use_id` for a tool call |
| Did the sandbox's network proxy refuse a connection or request from a Bash or PowerShell command? | `safety_event` with `sandbox_violation_count` present and not `"0"` | `sandbox_violation_count`, `category`, `sandbox_enabled`, `tool_use_id` |

Choose `tool_decision` for a rule about the outcome and its origin, whether configuration, a hook, or the user. It adds `tool_parameters` once `OTEL_LOG_TOOL_DETAILS=1` is set.

Choose `safety_event` when the sessions fall in the version range and you want the specific check. Example `category` values are `"managed_policy"`, `"permission_rule"`, `"hook"`, and `"auto_mode_block"`, and a call that never ran has `decision` `"reject"`. Some calls produce no safety event at all, so a missing one doesn't establish what happened to a call.